A records officer has just received Claude Desktop through her agency's Claude for Government deployment. She has three jobs on her list: ask a quick question about a date format, reorganize a folder of scanned forms over the afternoon, and help a colleague fix a small script. She wonders whether one window handles all of them.

The Claude Desktop application offers three ways to work with Claude, and each of her jobs matches one. **Chat** is for simple conversations, so the date-format question goes there. **Cowork** is for longer tasks with a local workspace folder, which suits the folder of forms. **Code** is for software development, so the script belongs there. She picks among Chat, Cowork and Code according to the size and kind of task.